**When to choose OAuth for an MCP server**

OAuth is a standard that lets each person sign in with their own account, and it's the sign-in option to choose for an MCP server used with Claude if any tool needs to do one of three things: record who did something, show a person's own data, or be limited to some members of an organization. One such tool is enough. A server that books meeting rooms for staff needs OAuth, whereas a server that searches the staff handbook can use an API key, because it doesn't need to know who each user is.